**`modelOverrides` example for Opus 4.6 on Amazon Bedrock**

`modelOverrides` in Claude Code's `settings.json` takes an Anthropic model ID as the key and a provider model ID as the value. In the entry below, the key `claude-opus-4-6` stands for Opus 4.6 and the value is the ARN of an Amazon Bedrock inference profile named `example` in `us-east-1`. With this entry in place, every Claude Code call for Opus 4.6 is routed to that profile.

```json
{
  "modelOverrides": {
    "claude-opus-4-6": "arn:aws:bedrock:us-east-1:123456789012:inference-profile/example"
  }
}
```